The one-property minimum is a rule of the Claude Java SDK: every class used to derive a JSON schema for structured outputs must yield at least one schema property, or validation fails with an error. Typical triggers are these:

- The class declares neither fields nor getter methods.
- Jackson's `@JsonIgnore`, which excludes a member, is on every `public` member.
- None of the non-`public` members carries `@JsonProperty`, the annotation that would include it.
- A field has a `Map` type, which generates an empty `"properties"` field.